**Q: I've been searching for the "missing input" error code in MCP's multi round-trip requests and can't find it. Which number is it?**

There isn't one, by design. The authors of Model Context Protocol SEP-2322 (Multi Round-Trip Requests, Final, created 2026-02-03) discussed returning a specific application-level error code and decided against it, because the client may not have enough information to recover in all scenarios.

They relied on the existing mechanism for requesting input. When necessary information is missing, the server sends a new `InputRequiredResult`, the result that asks the client for more input, and requests the data again. That ensures a client can always recover. This decision belongs to the design as accepted, and any later protocol change would be in the current MCP specification and its changelog.